**Worked example: a long UI-repair agent on Claude Opus 4.7**

A developer is building an agent on the Claude API that reads screenshots of a web app, finds layout bugs and edits code. Runs are expected to last more than 30 minutes. Three Claude Opus 4.7 features shape the setup.

**Effort.** Claude Opus 4.7 added the effort level `xhigh`, which falls above `high` and below `max`. It is tuned for agentic and coding work that runs past 30 minutes with token budgets in the millions. That matches this job, so the developer selects it, and no beta header is needed.

**A budget for the loop.** The developer wants the agent to wrap up cleanly when tokens run low. Task budgets, launched in beta on Claude Opus 4.7, provide an advisory token allowance for an entire agentic loop: thinking, tool calls, tool results and output all count. Claude Opus 4.7 sees a running countdown and relies on it to decide what to do first and to finish gracefully. The requests must include the beta header `task-budgets-2026-03-13`.

**Screenshots.** Claude Opus 4.7 accepts images up to 2,576 pixels on the long edge, raised from 1,568. A screenshot 2,400 pixels on its long edge is over the old maximum and within the new one. High-resolution input is automatic and has no header. It improves screenshot understanding, computer use and document analysis, but an image might consume up to roughly 3x more image tokens than on prior models.

The developer therefore sends one beta header for these three features, and re-estimates token use before reusing figures from an older model.